During a pilot, a developer at a tutoring company connected the firm's Google Cloud project to an Anthropic organization set up for internal experiments. The schools that buy the product are served on the Claude API from a different organization. Now she wants each school to carry one identifier on both platforms, and she can't find a button to switch the project over.

Those identifiers are user profile IDs. For Claude Models on Google Cloud (Google managed), a company that also serves end customers on the Claude API creates every user profile in the organization serving them there, and links its projects to it. Moving a linked project goes through the Anthropic account team. She can't unlink it herself, and the Verification Portal refuses a project already linked to another organization. Moving a linked AWS account for Amazon Bedrock takes the same route.